`last_results` lets the results helper in Anthropic's Python async tool loop tutorial for the Claude Messages API rebuild the last `user` message, which it expects to hold nothing but results. To accept more user messages, store the user's text separately and have the helper build each `user` message with the text after the results. A new user message should also end any waiting, in a hold of a `wait` call and after Claude ends its turn.

```python
def add_results(results: list[ToolResultBlockParam]) -> None:
    if last_results:
        messages.pop()
    for result in results:
        last_results[result["tool_use_id"]] = result
    messages.append({"role": "user", "content": list(last_results.values())})
```